`BetaRBACRolePermission` is the object that the Claude API's beta List RBAC Role Permissions endpoint returns for each permission a role grants. It has three fields. `type` is the object type and is always `"rbac_role_permission"`. `action` is a string that names the action granted on the resource. `resource` describes what the permission applies to. The values that `action` can take depend on the kind of resource, so the two fields are read together. The RBAC Roles API, which includes this endpoint, is limited to Claude Enterprise organizations.